A site reliability engineer has a telemetry endpoint that accepts data from his backend services without trouble. He configures it to receive activity from Claude in Excel, expects an Anthropic server to call it, and sees no data arrive.

Claude for M365 exports differently from a backend service. The add-in sends its telemetry from each user's browser: the taskpane at `https://pivot.claude.ai` posts directly to the custom OpenTelemetry collector endpoint. Every export is therefore a cross-origin request, and the endpoint must support CORS, the browser mechanism by which a server permits requests from another origin.

To fix it, he makes the endpoint answer the `OPTIONS` preflight with `Access-Control-Allow-Origin` covering `https://pivot.claude.ai` and `Access-Control-Allow-Headers` covering `Content-Type` plus any headers configured for the export. The `POST` response needs the same `Access-Control-Allow-Origin` header.